**Q: What does the final verdict of an eval-audit-and-sweep run look like?**

It is one or two sentences, not a table. Anthropic's eval-audit-and-sweep skill tells Claude to end a sweep that way and offers sample wording, whose figures illustrate the format:

> For this eval, `claude-sonnet-4-6` with `effort=medium` and thinking off reaches the same 94% pass rate as Opus at roughly one-third the cost per success ($0.021 vs $0.068) and half the latency. Consider Opus only if the 6% it additionally solves are disproportionately high-value.

The sample names a model, an effort level and a thinking setting. It compares pass rate, cost per success and latency with a bigger model, then says when the bigger model would still be worth choosing.